`encrypted_content` and `text` are the two forms in which a client can receive advice from the Claude API's beta advisor tool, inside an `advisor_tool_result` block. The form has no effect on executor-side prompt caching. The executor, the model that requested the advice and continues the task, always has the plaintext advice in its prompt. A `cache_control` breakpoint after the result block in a later request therefore behaves identically for both variants.